On a shared lab workstation that runs a Claude Code version older than v2.1.346, a research programmer notices `Not loaded: custom /ship, /steward`. Her team had written two small helper commands with exactly those names for packaging experiment results.

Before v2.1.346, Claude Code reported a clash between a custom skill or command and its built-in `/ship` or `/steward` with one of three lines: `Not loaded: your /ship`, `Not loaded: a custom /ship`, or `Not loaded: custom /ship, /steward`. The built-in `/ship` opens a pull request and has Claude follow up on it, and `/steward` does that follow-up for a pull request that's already open, so both names are reserved.

For these older messages, the fix is to give the custom skill or command a different name, for example `package-results`, and then restart Claude Code.